Logs from a pub-quiz app's Claude API calls look inconsistent. Short fact lookups come back with no reasoning attached, while tie-breaker puzzles come back with plenty. The developer suspects that his setting is being dropped on some calls.

The setting is working. With adaptive thinking (`thinking` set to `{"type": "adaptive"}`) on a supported model such as Claude Opus 5.6, Claude weighs how complex the input is and whether reasoning would improve the answer. A factual question can get no thinking block at all, a thinking block being the part of the response that holds the reasoning. A multistep problem gets a long one.

One test at the default effort shows the spread: a question about a capital city took 0–6 thinking tokens, and a pricing problem with two options took 90–163. To see his own numbers, the developer reads `thinking_tokens` under `output_tokens_details` in each response's usage.